**Q: All our pipelines get tokens from GitHub Actions, but release jobs and test jobs should act as different identities on the Claude API. Do I have to register GitHub twice?**

Register it once and write two federation rules. In Workload Identity Federation, a federation issuer (`fdis_...`) stands for the identity provider, and a federation rule (`fdrl_...`) ties that issuer to a service account. Each rule states: "when a JWT from issuer X has claims that look like Y, mint a token for service account Z with scope S."

A single issuer can have many rules, for instance one for each team, namespace, or permission level. Give the release jobs a rule that matches their claims and targets one service account, then give the test jobs a second rule that targets another.